`screenshot` and `zoom` are the two member tools of the Claude API's computer toolset (`computer_toolset_20260801`) whose `tool_result` needs an image. A member tool is one of the individual desktop actions in the toolset. For all the others, `left_click` and `type` among them, the text `OK` is a sufficient result. Whichever content a result holds, it still echoes `"toolset_name": "computer"`.